*Does `drop_block_probe.py` alter my requests before it sends them, or are they replayed untouched?*

It applies two safeguards. The script replays captured Claude API requests to find thinking blocks invalidated by history edits on models with preserved thinking, such as Claude Fable 5.2 or Claude Haiku 5.5.

First, `max_tokens` is capped at 16 by default. The API decides whether a replayed thinking block matches its conversation before the first output token, so a longer answer would add nothing to the verdict.

Second, `tool_choice` is set to `none` on every request that declares tools. No tool can then be called during the replay, whether it is server-side (web search, code execution, MCP connectors) or your harness's own. The tool definitions stay in place, because the check compares them while ignoring `tool_choice`.